Before recommending a meeting-notes add-on for Claude to the staff of a publishing house, an IT administrator wants a quick sense of its size. How many actions does it expose, and what areas do they touch?

The Meeting.ai connector in the Claude marketplace lists 17 tools. Each tool name begins with a prefix, and the prefixes sort them into four groups. The meetings group is the largest, with 10 tools, among them `meetings_search`. The drive group has 3, including `drive_rename`. Contacts has 2 tools, such as `contacts_update`, and workspace also has 2, such as `workspace_list`.

The administrator can check the count by adding the groups: 10 + 3 + 2 + 2 = 17. More than half of the tools carry the `meetings_` prefix, which fits the listing's stated purpose of recording, reading and sharing meeting notes with Claude.